Ticket buyers are served from one Claude organization at a concert-ticketing company, while staff tools live in another. The request for Anthropic's safeguards came from the staff-tools team, so their developer intends to start the paperwork from the internal side.

Enterprise Frontier Safeguards (EFS, in beta) works the other way round. When a company serves customers from a separate organization, it applies from that customer-serving organization and leaves the Verification Portal, Anthropic's program application site, unopened in the internal one.

The next move depends on the platform. On Claude Platform, the company links its internal organization after approval, and opening the portal from it before then can block the link. On Claude Platform on AWS or Claude Models on Google Cloud (Anthropic managed), the company contacts its account team to use EFS in the internal organization instead of opening the portal there.